`maxEffortLevel` is a Claude Code setting that caps the effort level a session can use, while lower levels stay available. Effort level governs how much Claude reasons: lower levels are faster and cheaper, and higher levels reason more deeply. The key takes one of the strings `"low"`, `"medium"`, `"high"`, `"xhigh"` or `"max"`, and `"max"` sets no cap. By default it's unset, so no cap applies. It requires Claude Code v2.1.267 or later.

```json
{
  "maxEffortLevel": "medium"
}
```